**Q: Wish list for our Claude apps gateway: show a message at login, pick the model list ourselves, give teams different settings, ship metrics to our monitoring, and stress-test it without hitting a provider. Doable?**

Each item maps to an optional section of the Claude apps gateway's `gateway.yaml`:

- `login_notice` shows developers a notice when they sign in.
- `models` and `auto_include_builtin_models` give you an admin-curated model list and per-upstream IDs.
- `managed` applies managed settings policies by identity provider (IdP) group.
- `telemetry` forwards OTLP data to your observability stack. Enabling it also requires `listen.public_url` to be set.
- `load_test_mode` lets you load test the gateway without calling a model provider.

Sections you don't include fall back to their defaults.